To package workflows, reference materials and best practices for one project so that Claude Code can use them, a developer writes a file at `.claude/skills/<name>/SKILL.md`. The result is a skill, a unit of packaged expertise. This definition and file location appear in the skills reference of claude-automation-recommender, the skill that the claude-code-setup plugin provides in the anthropics/claude-plugins-official GitHub repository.